`Version: unknown` in the output of `claude plugin list` can mean that Claude Code couldn't read a git commit. For a plugin installed from a git repository, Claude Code uses the commit as the plugin's version. The symptom can affect a plugin that has its own repository as well as one stored inside a git-hosted marketplace, which is a catalog Claude Code installs plugins from.